An admin who declines to install a missing runtime ends the Claude Office add-in's direct cloud setup at its preliminary checks. The `/claude-for-msft-365-install:setup` command directs Claude to test for the runtime up front:

```bash
node --version
```

When nothing is found, Claude is not to install silently. It requests permission, and only after agreement runs `brew install node` on Mac, `winget install OpenJS.NodeJS` on Windows, or the equivalent in another package manager. The reason for the check is that Steps 4 and 6 of the wizard call `node` and `npx`, which come from Node.js.